**Q: If I miss the cutoff for the Claude Science desktop app, I can still bring my old work into Claude afterwards, can't I?**

Yes. Work from the Claude Science desktop app is stored on the computer or server that you used to access the app, so you can add it to Claude even after access to the app ends. From that same device, visit claude.ai/move-claude-science and follow the steps to select which work you want to add. On Team and Enterprise plans, your admin may need to set this up first. Adding work uploads a copy to your Claude account, and the originals stay where they are.